**What goes in the JSON body when I imitate Claude's first upload call to my connector with curl?**

Send a `tools/call` body that describes the file and declares the experimental MCP files extension (`io.modelcontextprotocol/files`):

```json
{"jsonrpc": "2.0", "id": 1, "method": "tools/call", "params": {
  "name": "save_to_folder",
  "arguments": {"folderId": "fld_8c1a", "file": {
    "id": "file-1", "name": "Q3 report.pdf",
    "mimeType": "application/pdf", "size": 41204133}},
  "_meta": {
    "io.modelcontextprotocol/protocolVersion": "2026-07-28",
    "io.modelcontextprotocol/clientInfo": {"name": "test", "version": "1"},
    "io.modelcontextprotocol/clientCapabilities": {"extensions": {
      "io.modelcontextprotocol/files": {"upload": {}, "download": {}}}}}}}
```

The `file` argument has `id`, `name`, `mimeType` and `size`. Set `size` to the size of a file that you actually have, and add `digest` if your schema requires it. The `_meta` object inside `params` carries the protocol version, the client info, and the capabilities that declare `upload` and `download`. Use your own tool name and arguments.